Three parties exchange messages during a Claude login: the browser, the app's server and `auth.claude.com`. The server answers the click with a redirect carrying a PKCE code challenge. After the user approves, the browser delivers a callback whose `state` and `iss` values the server inspects. Next the server trades the code plus its code verifier for an ID token, confirms that the token is valid, and finally creates or links an account. These server-side actions, performed on each click, make up the five steps of Sign in with Claude (Claude Platform, beta).